**The `Jump to bottom` button in Claude Code**

`Jump to bottom` is a button that floats over the bottom edge of the transcript while you are scrolled up in Claude Code's fullscreen rendering, a research preview. When new output arrives, it displays a count such as `3 new messages`. Clicking it resumes auto-follow, the behavior that keeps the view on the newest output. Pressing `Ctrl+End` or scrolling all the way down does the same, although `Ctrl+End` doesn't reach Claude Code from a Mac keyboard.